**Before I re-upload to clear `registration_pending`, is there a side effect I should warn the team about?**

Yes. The repeat upload reruns skill registration, but it also stores one more identical version, which is normally served at once. Members can then lose the plugin through content scanning.

The re-upload is still the Plugins API's recovery step, even if the response had `x-should-retry: false` or the first version's scan is still `processing`. Its form depends on the endpoint that failed:

* **Create a plugin:** The plugin exists, and a second create returns `409 plugin_name_taken`. Upload the files as a version of `details.plugin_id`.
* **Create a version:** The version was stored as `details.plugin_version_id`. Send the same request again, first waiting out `retry-after` if that header is present.